**Open Safety Cases and a bucket swap: which comes first?**

*We have a couple of Safety Cases open in a workspace and a planned switch to a new S3 bucket this week. Does the order matter?*

It does, and the Safety Cases go first. With Enterprise Frontier Safeguards (EFS, in beta) and a customer-owned Amazon S3 bucket, respond to the workspace's open Safety Cases and then wait until they close. Only after that should you change or remove the workspace's bucket. Sending a response isn't enough on its own, since the cases need to be closed. If you change or remove the bucket earlier, Anthropic might not read your response file. If the cases are still open this week, postpone the switch.